**Profile: Joel Hron's view of AI at Thomson Reuters**

Joel Hron, CTO at Thomson Reuters, is the main company voice in Anthropic's case study of how Thomson Reuters uses Claude. His remarks cover what AI is for, why he chose Anthropic, what professionals gain and where the work was heading.

On purpose, Hron starts with people. Thomson Reuters has experts in many domains who generate content and workflows, and he says the company pairs that real human knowledge with advanced technology. "For us, AI is a tool to facilitate the distribution of that expertise through our software," he said.

His interest in Anthropic began with values. Anthropic's stance on safety and ethics drew him early on, he said, because it "really aligned with our core ideologies."

When describing benefits, Hron does not stop at faster access to information. "There's tremendous value in giving professionals multiple sides and perspectives of complex problems," he said. The case study translates this into two outcomes: tax professionals can understand several perspectives on a complex issue, and lawyers get deeper insight for negotiating contracts and shaping legal strategy.

His forward-looking comments return to the people who produce the content. When the case study was written, Thomson Reuters was exploring computer vision to make editorial curation more efficient, alongside agent frameworks for complex tax workflows. Hron observed that the editorial workforce spends significant time building and curating content, and he saw tremendous potential to speed up that work with Anthropic's computer vision and tool use capabilities. He also said the company had "been vocal about our AI investment as a strategic part of our products going forward."